**Deprecated scope: no per-customer credential**

The deprecated scope in Linked billing (Claude Platform OAuth, beta) is the exception to the rule that linked customers come with their own credential. Normally a linked customer has an OAuth access token that can bill only that customer, suited to code you don't fully control, such as a single-tenant deployment. A customer whose approval covered only the deprecated scope has no such access token.